**Q: Late in the month, every Claude API call started failing with 429. Traffic is down to almost nothing and it still fails. Shouldn't a rate limit have reset by now?**

This pattern fits the monthly spend cap rather than a per-minute limit. Your organization's usage tier has a cap on monthly spend, and when you reach it the Claude API responds with HTTP 429, the same status it uses for too many requests or tokens per minute.

Look at the response headers. A spend-cap 429 arrives without a `retry-after` header, so there is no wait time to follow. Slowing down or resending won't help either, since retries continue to fail until access resumes. This is the exception to the rule that a Claude API 429 is retryable, so stop the retry loop for it.